**Is there a worked example of assigning owners to Claude Enterprise rollout decisions?**

Claude Academy uses an example company called Pluto. Its IT lead holds the Owner role, runs the identity provider and knows what the directory can express, so that person owns Structure & Identity. Governance belongs to the AI Center of Excellence lead, whose function covers change management and enablement, while the IT lead holds the settings behind it.

The CFO's delegate owns Spend because they hold the budget line the rollout draws on. Visibility goes to the risk lead for Payments & Trust, who answers for data risk under Pluto's financial regulation. The IT lead also owns Access, with that risk lead co-signing connector grants that write.